Coach Okafor wants a basketball that drops from the top of a tiny Slack animation, gathers speed, and hops on the floor. The bounce concept in Anthropic's slack-gif-creator skill, a toolkit Claude can load for making Slack GIFs, covers an object that falls and bounces.

It relies on easing, meaning smooth motion instead of linear motion, supplied by `interpolate()` from `core.easing`. The fall uses `easing='ease_in'`, which accelerates, and the landing uses `easing='bounce_out'`:

```python
from core.easing import interpolate

t = i / (num_frames - 1)
y = interpolate(start=0, end=400, t=t, easing='bounce_out')
```

The value `t` runs from 0.0 to 1.0 across the frames. The skill also says to apply gravity by increasing the y velocity on each frame, so the coach's ball falls faster the longer it drops.